Counting tools is a quick way to choose how a Claude API application exposes them. An assistant with 8 tools falls below the threshold of 10 and is better served by standard tool calling, which loads all definitions at the start. An assistant with 25 tools, or one that combines several MCP servers into 200+ tools, meets the criteria for letting Claude search the catalog and load what it needs. That second approach is the tool search tool.